Farida runs the booking system for a chain of dental clinics and has added an assistant built on the Anthropic API. In testing, she typed a patient's preferred weekday, sent it, and two requests later asked Claude which day had been mentioned. It had nothing to go on. She spent an hour searching for a place where past exchanges might be kept on Anthropic's side.

There is no such place for these requests. The Anthropic API and Claude do not store messages or conversation history, a property called being stateless. Every request is completely independent of the ones before it and carries no memory of them. Claude works from the messages inside the current request. For her assistant to use the weekday later, Farida's code has to keep that earlier exchange and include it in each new request.